**How the self-hosted Agent Proxy keeps credentials out of Claude Code sessions**

A proxy is a program that stands between a client and the services that the client calls, so that requests pass through it on their way. The self-hosted Agent Proxy for Claude Code, a beta product from Anthropic, applies this arrangement to Claude Code sessions that run on an organization's self-hosted runners. It is a Linux program, and the organization runs it inside its own network, positioned between those sessions and the services they call.

Two things happen to a request at the proxy. First, the proxy checks the request with Anthropic's servers, and it does so for each request. Second, when a request is allowed, the proxy adds the organization's credentials to it. The credentials are attached at the proxy, so a session can work with the organization's internal APIs and tools without ever being handed the credentials of those services.

The proxy's position in the middle is not enforced by the proxy alone. Anthropic warns that sessions can connect to other hosts directly unless the organization has network rules that limit its runners to the proxy. An organization that wants the Agent Proxy to be the only route out of its runners needs both pieces: the Linux program and the network rules that confine the runners to it.